**Q: I can't find a sample repo folder for the "explore an unfamiliar codebase" notebook in the Managed Agents example data. Someone must have forgotten to commit it?**

Nothing is missing. `CMA_explore_unfamiliar_codebase.py`, a Claude Managed Agents notebook in Anthropic's claude-cookbooks repository, generates its repository fixture in memory with `utilities.make_unfamiliar_repo_zip()` instead of checking it in. The reasons given in the example data's `OVERVIEW.md` are that the helper is shorter and easier to read than a directory of stub files would be, and that it keeps the planted trap in one obvious place. That trap is a stale `ARCHITECTURE.md` describing an old monolithic layout that no longer matches the real microservices code.